# Decision guide: which credential goes on a Create External Key request?

Create External Key (`POST /v1/organizations/external_keys`) is the beta Claude API endpoint that records a KMS key as an external key config owned by your organization. It can be called by three routes, and each has its own way to authenticate. Pick the entry that matches where you send the request.

**Are you calling `api.anthropic.com`?** Send your Anthropic API key as a bearer value:

```bash
-H "Authorization: Bearer $ANTHROPIC_API_KEY"
```

**Are you calling Claude Platform on AWS?** Drop the API key header and sign with AWS Signature Version 4 (SigV4):

```bash
--aws-sigv4 "aws:amz:$AWS_REGION:aws-external-anthropic" \
--user "$AWS_ACCESS_KEY_ID:$AWS_SECRET_ACCESS_KEY"
```

The last field of the signing string is the SigV4 service name. To recall it, look at the host `aws-external-anthropic.$AWS_REGION.api.aws`: its opening label and the service name are both `aws-external-anthropic`. Anthropic's AWS example further sends `x-amz-security-token` and `anthropic-workspace-id` headers.

**Are you calling Google Cloud (Anthropic managed)?** Keep the bearer scheme but fill it with a Google access token in place of the Anthropic API key:

```bash
-H "Authorization: Bearer $(gcloud auth application-default print-access-token)"
```

Follow the route when choosing, not the provider of the key being registered. Anthropic's examples for all three routes post the same JSON body, which describes an AWS KMS key with `"type": "aws"`, yet only the Claude Platform on AWS example is signed with AWS credentials. Between the examples, the differences are confined to the URL, the authentication and the workspace header.